To look up one Claude Tag Bundle by its identifier, send a GET request to `/v1/organizations/claude_tag/bundles/{bundle_id}` on the Claude API. A Bundle is the named collection of connectors, Plugins, repositories, credentials, and domains that Claude can use in Slack. This request returns exactly one Bundle, without the access it grants, and the beta endpoint that handles it is called Get Bundle.